**Wording that belongs and wording that does not: the Clinical Trial Forecast style guide**

Reports from Anthropic's Clinical Trial Forecast skill (anthropics/life-sciences) are written for a reader with a background in pharma development or biostatistics. The style guide sorts language by what that reader can follow and how much confidence the evidence supports.

| Area | Expected | Not allowed |
|---|---|---|
| Vocabulary | Standard terms of the trade, used without explanation | The model's own private vocabulary |
| Names in the Summary and narrative prose | Each quantity named by what it is, and each scenario explained in a clause | Parameter ids, Greek symbols, mixture or component labels, scenario codes, other invented names |
| Certainty | Ranges for derived numbers | "will", "cannot" or "unreachable" on estimates or on medium- or low-confidence evidence |
| The report's own sequencing or timing | Signals such as "we propose" or "we estimate", or framing a passage as a plan | Wording that makes it read as standard practice |

The trade terms that the guide lists are responder difference in percentage points, non-responder imputation, estimand, co-primary, alpha allocation, attenuation, winner's curse, mixture prior, conditional power, Monte Carlo interval, MMRM, retrieved-dropout imputation and tipping-point analysis.

Ids and symbols are kept out of the prose because someone outside the project has no way to follow them. They still have a home in the appendix and the parameter table, each paired once with its plain name.

On certainty, every headline claim also states its confidence as H, M or L (high, medium or low) along with its load-bearing assumption. The text may never sound more confident than the material beneath it. For sequencing and timing, the guide treats the choice of signal as a judgement call.